The developer of an interactive mystery game wants Claude, as narrator, to stay consistent over a long session. He assumes that all of the reasoning from earlier scenes carries forward identically on any Claude model, and he plans a model switch without retesting.

That assumption is unsafe. On the Claude API, reasoning arrives in thinking blocks, and which earlier thinking blocks are kept from previous turns depends on the model. He should check that behavior for the specific model he moves to.

Trimming the blocks by hand is risky. If a thinking block is edited, reordered or dropped from a run of blocks, the API returns a 400 `invalid_request_error`. The cause can be in any assistant turn, although the message says `latest`. His game should send each assistant turn back exactly as it came, including `redacted_thinking` blocks.